After the primary owner of a Claude Enterprise organization hands over an Analytics API key, a developer using cURL needs to know where to put it and where to send it. The key is the value of the `x-api-key` header, and `anthropic-version` accompanies it as a second header. The request goes to an endpoint under `https://api.anthropic.com/v1/organizations/analytics/`, the location of the Claude Enterprise Analytics API.